**If I run `terraform destroy` and one Anthropic resource is protected, does it skip that one and tear down the rest? I'd like to know before I try it.**

No, nothing gets torn down. When a resource has `deletion_protection` on, the Anthropic Terraform provider stops with an error instead of destroying or replacing it. If `terraform destroy` would remove a protected resource, the plan fails and nothing is destroyed. Deleting a protected resource's block from your configuration gives the same result.

Replacement through configuration is covered too. Some edits replace a resource, such as changing `display_name` on an `anthropic_skill`. While protection is on, a plan containing an edit like that fails.